When a file such as `report.pdf` sits on disk and has to go to the Claude Files API from Rust, the first step is to prepare it with its path and MIME type. The Anthropic Rust SDK takes the path through the async `Upload::from_path` and the MIME type, here `application/pdf`, through `content_type()`. What comes out is an `anthropic::Upload`.

```rust
let upload = anthropic::Upload::from_path("report.pdf")
    .await?
    .content_type("application/pdf");
```